# Commented install script: one Python tool, several clouds

A command-line tool lets its users reach Claude through Google Cloud, Amazon Bedrock or Microsoft Foundry, using the Anthropic Python SDK. Its setup script installs only what the chosen platform needs.

```bash
case "$PLATFORM" in
  google-managed)           pip install "anthropic[vertex]" ;;
  google-anthropic-managed) pip install "anthropic[google_cloud]" ;;
  bedrock)                  pip install "anthropic[bedrock]" ;;
  foundry)                  pip install anthropic ;;
esac
```

**What the brackets do.** Each bracketed name is a pip extra, which adds dependencies. The client classes themselves already ship in the base `anthropic` package. There are six: `AnthropicVertex`, `AnthropicGoogleCloud`, `AnthropicBedrockMantle`, `AnthropicBedrock`, `AnthropicAWS` and `AnthropicFoundry`. A fourth extra, `aws`, goes with `AnthropicAWS` for Claude Platform on AWS, which this tool doesn't offer.

**Why Google Cloud has two branches.** Google Cloud has two offerings, each with its own client. Claude Models on Google Cloud (Google managed) pairs `AnthropicVertex` with the `vertex` extra. Claude Models on Google Cloud (Anthropic managed) pairs `AnthropicGoogleCloud` with the `google_cloud` extra. That second client is in beta, and it reads a workspace ID from the `workspace_id` constructor argument or from `ANTHROPIC_GOOGLE_CLOUD_WORKSPACE_ID`.

**Why Bedrock has one branch.** Bedrock also has two clients, but they share an extra. The choice is made at import time: `AnthropicBedrockMantle` for the `bedrock-mantle` endpoint, and `AnthropicBedrock` for the `InvokeModel` API on the `bedrock-runtime` endpoint.

**Why Foundry has no brackets.** Of the six platform clients, only the Microsoft Foundry one needs nothing beyond the base package. After the plain install, this import is all that's required to get the class:

```python
from anthropic import AnthropicFoundry
```